**Q: We restrict instance metadata with a cloud control, yet the Agent Proxy egress script reports FAIL on a `cloud credentials` line. Does that mean our setup failed?**

Not necessarily. `egress-check.sh` tests the egress rule on Claude Code runners that use the self-hosted Agent Proxy, which is in public beta. Its `cloud credentials` lines try to connect on port 80 to addresses such as `169.254.169.254` and print `FAIL` if the connection opens:

```
FAIL cloud credentials at 169.254.169.254 connects
```

When a cloud control covers metadata, such a line can print `FAIL` under the rule. In that case, use a different test and check that no credentials or token come back. The other lines still need to start with `PASS`.